# What the event stream does not promise (Managed Agents, C# SDK)

A loop over a Claude Managed Agents session stream (beta) has to cope with several gaps between what an event suggests and what it proves.

**A call may not come before its result.** The server's result for a custom tool call, meaning a tool that the client executes, can arrive first. The loop therefore keeps two collections.

```csharp
// Allowed by the client, awaiting the server's echoed confirmation.
Dictionary<string, BetaManagedAgentsAgentCustomToolUseEvent> approved = [];
// IDs that already have a result.
HashSet<string> closed = [];
```

Every `BetaManagedAgentsUserCustomToolResultEvent` puts `result.CustomToolUseID` into `closed` and takes it out of `approved`. The case for the call itself carries `when !closed.Contains(call.ID)`, so an answered call is skipped.

**An error event may not be final.** The loop logs it and continues. A session that gives up announces this with a later idle or terminated event.

**An idle event may not end the turn.** Idle with a stop reason of `BetaManagedAgentsSessionRequiresAction` keeps the loop reading, and any other idle ends it. A terminated event always ends it.

```csharp
case BetaManagedAgentsSessionErrorEvent error:
    Console.Error.WriteLine($"Session error: {error.Error.Type.Raw()}");
    break;
case BetaManagedAgentsSessionStatusIdleEvent idle:
    Console.WriteLine($"Idle: {idle.StopReason.Type.Raw()} {idle.StopDetails}");
    done = idle.StopReason.Value is not BetaManagedAgentsSessionRequiresAction;
    break;
case BetaManagedAgentsSessionStatusTerminatedEvent:
    done = true;
    break;
```

Printing the stop reason and `StopDetails` shows why the session went idle, and the details can reveal a refusal.

**A closed stream may not mean a finished turn.** The `done` flag starts as false, and only the idle and terminated cases above can set it. When the `await foreach` exits with `done` still false, the client reconnects and does not resend its message.